A strategy analyst is preparing a forecast for a consulting firm's board and needs to judge whether client appetite for AI agents will hold up, and what might limit growth. One practitioner's view comes from Quantium, an AI and data analytics company headquartered in Australia. Speaking to Anthropic in a Q&A, Justin Spratt, Quantium's Executive, AI Partnerships, said demand for agents over the next two to three years "appears to be exponential." Someone, he said, must build and manage those agents to ensure economic value is delivered to the client, which he called a much bigger opportunity space than the one Quantium was operating in two years earlier. On the limiting factor he was direct: "The constraint isn't demand. It's change management."